Versions of Claude's web search tool from `web_search_20260209` onward, including `web_search_20260318`, are by default not eligible for HIPAA readiness or for the Legacy ZDR and EFS ZDR forms of zero data retention. The cause is dynamic filtering, meaning code that Claude writes and runs to narrow search results. To use one of these versions with that filtering disabled, add the following property to the tool:

```json
"allowed_callers": ["direct"]
```